**A reliable opt-out from Anthropic's crawling**

For an opt-out to take hold, Anthropic has to be able to read the site's stated preference. Alternate methods can get in the way of that: an owner who blocks the IP addresses used by ClaudeBot, Claude-User or Claude-SearchBot hinders Anthropic from reading the very file that carries the directives, so the result may be incorrect or may not last. The required method is to modify robots.txt, the site's file of crawler directives.